`ant profile activate` switches the `ant` CLI back to an earlier profile after `org:admin` work on a Claude Console organization. If `default` was active before the admin sign-in, run:

```bash
ant profile activate default
```

With no profile other than the one you signed in under, use this command so that the admin profile doesn't stay active:

```bash
ant auth logout --all
```

It revokes the tokens on the server and removes every profile and credential.